**Q: My Managed Agents session has a file I'd like on my own disk. What's the Ruby for pulling it down and saving it?**

Get the file's ID by listing the session's files, pass it to `client.beta.files.download`, and write out the content:

```ruby
files = client.beta.files.list(
  scope_id: "sesn_abc123",
  betas: ["managed-agents-2026-04-01"]
)
content = client.beta.files.download(files.data[0].id)
File.binwrite("output.txt", content.read)
```

In the listing, `scope_id` holds the session ID, and the `managed-agents-2026-04-01` beta goes with it. This example takes the first file, `files.data[0]`; choose another entry if that is the one you want. The download call returns an object that you call `read` on, and Ruby's `File.binwrite` saves the result to the local path you name, here `output.txt`.